A marketer reviewing Q3 results wants to see which campaigns led or lagged, how each channel contributed, and what moving budget would likely achieve. In Claude Academy's campaign analysis example, Claude answered each question with one part of an Excel dashboard. Conditionally formatted ROI, CPA (cost per acquisition) and conversion rate per campaign made up the Campaign Overview. Per-channel results and cross-channel attribution insights made up the Channel Analysis. Reallocation advice with projected impact made up the Budget Optimization Model.